Business analysts who need data infrastructure used to depend on people with specialized engineering expertise to build it. On Matillion's data integration platform, according to Anthropic's case study of the company, analysts can now serve themselves by stating their requirements in plain English and receiving production-ready pipelines in return. The tool that turns those descriptions into pipelines is Maia, Matillion's Claude-powered AI assistant.